**`reach`, `source`, and other open-ended strings**

`reach`, a marketplace's `source`, component types, scan fields, and error codes are string values in the Claude Enterprise Plugins API, and none of them has a closed set of values. Each one, like every other string value the API returns, might gain new values at any time. A client that meets a value it has never seen should handle it as it would any unknown string and keep going rather than fail.